Moving an agent from the Claude API to Microsoft Foundry does not change the release stage of its token-countdown feature, and neither does moving it to Claude Platform on AWS, Claude Models on Google Cloud (Anthropic managed), or Claude Models on Google Cloud (Google managed). On each of these platforms the ability to give Claude an advisory token allowance for its agentic loop is in beta. That ability is named task budgets, and its beta header is `task-budgets-2026-03-13`.